**Q: My desktop automation agent uses Claude's computer use tool with prompt caching. The opening turns are text only, and then screen captures start arriving. Cache reads dipped right around there. Coincidence?**

Probably not. With the computer use tool on the Claude API, screenshot presence affects the messages cache, the part of the prompt cache that holds conversation history. The general rule behind it is that toggling images between present and absent invalidates the messages cache, and a move from image-free requests to requests with screenshots fits that rule.

The cache is a prefix hierarchy, `tools` → `system` → `messages`, in which a change invalidates its own level and everything after it. Messages come last, so this change leaves your cached tool definitions and system prompt intact.